**Q: In VS Code, Claude Code's plan mode used to flatly refuse some commands. Now it asks me about them. Did I change a setting by accident?**

Probably not, because a release changed this. Claude Code 2.1.332 (November 25, 2026) changed plan mode in VS Code and in the desktop app's Code tab for the case where no auto mode safety check can judge a command. Plan mode previously refused such a command, and with this release it asks for your approval. The change holds for plans that you entered from the Manual or Accept edits modes.